The eval for a garden-center plant-identification helper prints a score and little else, so a developer opens a blank file to write a harness that logs everything. The project has had several maintainers, and its scripts folder is crowded.

The `/claude-api hillclimb` flow, which improves a Claude-powered app in rounds against a fixed eval, puts a search ahead of that work. Each run needs four fields saved per case: the full transcript, `model`, `usage` (input, output and cache token counts) and the grade dict. A runner or wrapper for this same eval may already be in the codebase persisting them.

The developer therefore looks through the repository for anything that invokes the eval and writes those fields. Building a new runner comes only after that search turns up nothing suitable.